**`category` and `explanation` can both be `null`**

`category` and `explanation` accompany a Claude API refusal, but they aren't always filled in. When a refusal maps to no named category, each of the two fields is `null`. Sending the request again doesn't change this. Handling code should branch on `stop_reason`, which identifies the refusal through the value `refusal`, and the application should display a message that it wrote itself.